A pull request at a network-equipment maker upgrades two Python jobs at once. One writes release notes on Claude Opus 5 and should move to Claude Fable 5.2. The other reviews router code for flaws on Claude Mythos 5 and should move to Claude Mythos 5.2. The author guessed at the new names and wrote "5.2" with a dot.

Both model IDs use hyphens: `claude-fable-5-2` for Claude Fable 5.2 and `claude-mythos-5-2` for Claude Mythos 5.2.

```python
# Release notes job
model = "claude-opus-5"  # Before
model = "claude-fable-5-2"  # After

# Code review job
model = "claude-mythos-5"  # Before
model = "claude-mythos-5-2"  # After
```

Claude Mythos 5.2 is available only to organizations verified through Anthropic's verification programs, such as the Cyber Verification Program, so the team should confirm access before merging. The new ID is only the first step, since both moves include breaking changes such as rejected forced `tool_choice`.